**Zoom Meeting SDK, iOS: register delegates before or after calling join/start?**

Before. The Zoom plugin for Claude, found under `partner-built/zoom-plugin` in the `anthropics/knowledge-work-plugins` GitHub repository, lists this among the guardrails in its iOS Join/Start Pattern example: "Register delegates before initiating meeting transitions."

The guardrail covers both flows that the example describes, joining as an attendee and starting as a host. Delegates appear again in the attendee flow, whose final step is to observe meeting status and user/video delegate events after calling join with the meeting number, passcode and display name.